After a tutoring app starts calling `claude-opus-5-6`, its capacity script reports that no throughput ceiling exists for that model. The script searches group labels for "Opus 5.6" and finds nothing. In the Rate Limits API (part of Claude Platform's Admin API), several model versions can share one rate limit group, and the group's `display_name` doesn't always name all of them. This excerpt from an example organization response shows the case:

```json
"group": {
  "type": "model_group",
  "id": "rlg_01Hq7YkP3mZ9dTwRx4cVbN2s",
  "display_name": "Claude Opus 5.5"
},
"models": ["claude-opus-5-5", "claude-opus-5-6"]
```

Here Claude Opus 5.6 and Claude Opus 5.5 share this entry's limits, even though the label mentions only 5.5. The script should search the `models` list, which holds every model ID and alias counting against the group. The label is for display only and might change.